Camille teaches programming in Lyon and projects Claude Code onto a very wide classroom screen. She begins each session by asking for French and for a patient, tutor-like tone, and the long lines of text are hard to read from the back row.

Three Claude Code settings match her three needs. `language` has Claude respond in a language other than English. `outputStyle` changes Claude's role, tone, and output format by applying an output style. `maxProseWidth` caps how wide the prose in Claude's responses runs in a wide terminal.

All three can go in any settings file, whether user (`~/.claude/settings.json`), project (`.claude/settings.json`), local (`.claude/settings.local.json`), or managed by an organization. Camille stores them in the project file of her course repository and drops the opening instructions she used to type.